Because Autodesk Fusion's MCP server runs within the desktop app on the user's own machine and not in the cloud, its address is a local one that a plugin can set in advance. NetSuite and Infor M3 differ, since their addresses depend on the customer's account. Those two ERP connectors, along with Microsoft 365, are turned on by the user in Claude. As a result, Fusion alone appears in the `.mcp.json` file of the Claude for Manufacturing plugin.